**Q: When does my MCP server use an HTTP status versus a tool error? Requests come from a self-hosted Claude Managed Agents deployment.**

The dividing line is whether the tool has started. Before acting on a request, verify or introspect its token, checking the issuer, expiry, scope, and audience. Answer `401` when the token is missing or invalid, and `403` when a scope is missing.

After a tool has started, report any failure as a tool error instead. If you don't, the deployment can send the request again, and the tool runs twice. A tool that had already sent a message before failing would send it a second time.